`test-fixtures/corpus/threads/INC-2047.md` is a file in Anthropic's GitHub repository anthropics/oncall-kit, and its heading marks it "FICTIONAL — test fixture". It holds an invented incident thread dated 2026-06-27. Sam Wu writes at 08:45 that the docs build has been red on main since the morning, adds "no alert fired that I can see", and tags @ci-oncall. Kai Chen responds and posts the root cause (a markdown lint version broke the docs build), the fix (pinning the linter), a resolution at +22m with metrics back to baseline, and a note for next time that reads "dev report".